An Anthropic-hosted Claude Code cloud session goes through four stages after you submit a task. First, the repository is cloned to an Anthropic-managed VM, and your setup script runs if one is configured. Second, internet access is set according to the access level of your environment, the saved configuration for sessions. Third, Claude analyzes code, makes changes, runs tests, and checks its work. Fourth, it pushes its branch to GitHub at a stopping point. A self-hosted environment differs: the clone and all later stages run on your organization's own runners.